**Using a Claude model that has no constant yet**

Constants for new models arrive with releases of `ClaudeForFoundationModels`, the beta Swift package that connects Claude to Apple's Foundation Models framework (OS 27 betas). An ID with no constant can still be used, provided you state what the model accepts so the package knows which request fields to send. You do that by constructing a `ClaudeModel` and handing it to `name:` in place of a constant, with `auth` as the credential:

```swift
let model = ClaudeModel(
  id: "claude-experimental-x",
  capabilities: .init(effortLevels: [.low, .high], structuredOutput: true)
)
ClaudeLanguageModel(name: model, auth: auth)
```